**Q: I set `max_tokens` and capped my server tool with `max_uses`, so the total for a resumed turn is bounded. Correct?**

No. With Resumable Messages (beta on the Claude API), one turn can span several requests, as resuming requests continue it after each pause. `max_tokens`, `server_timeout_minutes` and a server tool's `max_uses` each limit only one request. None of the three caps the whole turn, and the API bills each request it serves.

The turn-level limit has to come from elsewhere. If your code resumes every pause, add up `usage` across the requests and stop at a limit you choose. If the SDK resumes automatically, set the SDK's limit on resuming requests.